**We launched a new team months after setting up tracing for the Claude API. Is the destination's workspace list locked in from day one?**

It isn't locked. You choose workspaces when you add a telemetry destination (the observability endpoint that receives the API's OpenTelemetry spans), and an organization admin can edit them afterward in the Claude Console:

1. Open the OpenTelemetry settings page at `https://platform.claude.com/settings/opentelemetry`.
2. Make sure the **Workspace** filter shows **All**.
3. Click the destination.
4. Change its **Workspaces** section.
5. Click **Save**.

If the destination is set to All, it already covers workspaces created later, so the new team's workspace needs no edit.